Two people must approve any sensitive operation carried out on Anthropic's side, and on the agency's side no administrative action goes unrecorded. Each one enters a hash-chained, tamper-evident audit log, which an organization's administrators can read without leaving the product. Anthropic stated these oversight controls on July 7, 2026 for Claude for Government.